**Q: Our support bot should answer from a vendor's live changelog page and their PDF datasheet. I already have both addresses. Which Claude Platform feature suits this?**

Use the web fetch tool. It is a stable feature that retrieves the full content of specific webpages and PDF documents and places that live content in Claude's context, which matches a case where the addresses are already known.

Check one thing before enabling it. Web fetch poses a data exfiltration risk, meaning data could leak out through fetch requests, in environments where Claude processes untrusted input alongside sensitive data. A support bot reads whatever its users type, so look at what else sits in the same context. Use web fetch only in trusted environments or when the data being handled is non-sensitive.